**Q: `VIDEO_SDK_TOKEN_ENDPOINT` comes from my own backend, not from Zoom Marketplace. Correct?**

Correct. The Zoom plugin for Claude, in Anthropic's knowledge-work-plugins repository, gives your backend deployment config as the place to find this value in its Video SDK environment variable reference. `VIDEO_SDK_TOKEN_ENDPOINT` is required, and it holds the URL that your clients call to fetch a short-lived Video SDK token. That makes it different from `ZOOM_VIDEO_SDK_KEY` and `ZOOM_VIDEO_SDK_SECRET`, the other two required variables, which both come from Zoom Marketplace under the Video SDK app's App Credentials. The token that the endpoint hands out is generated server-side.